Midway through generating a response, a model on the Claude API can receive strategic guidance from a more intelligent model. The model receiving the guidance is called the executor, and the one giving it is the advisor, which has to be at least as capable as the executor. A request gets this behavior by declaring a server-side tool, currently in beta, whose `name` is `advisor` and whose `type` is `advisor_20260301`; the advisor's model ID goes in that tool's `model` field.